**Recoloring several parts of the Claude Code interface at once**

Changing the brand accent, the plan mode border, the diff backgrounds and the message background together takes only one Claude Code custom theme. Color tokens from different groups can sit side by side in the theme's `overrides` object. Saved as `~/.claude/themes/midnight.json`, the following file makes all of those changes and appears in `/theme` under the label Midnight:

```json
{
  "name": "Midnight",
  "base": "dark",
  "overrides": {
    "claude": "#a78bfa",
    "planMode": "#38bdf8",
    "diffAdded": "#14532d",
    "diffRemoved": "#7f1d1d",
    "userMessageBackground": "#1e1b4b"
  }
}
```